**Where does the MCP Inspector keep my tokens?**

*I run it over SSH on a dev box and assumed everything lands in the system keychain, like on my laptop.*

Don't assume that over SSH. The MCP Inspector puts OAuth tokens, OAuth client secrets and stdio `env:` values in the OS keychain only when a keychain is available. Without one, it writes them to `~/.mcp-inspector/secrets.json`, and that file is unencrypted unless you supply a key. The no-keychain cases are headless and SSH sessions, Linux lacking libsecret or a Secret Service, Termux, and containers with a mounted volume. If a plain file isn't what you want, you can get a keychain working again, encrypt the file with a key, or keep secrets in memory only.